# Annotated Edits: Three Versions of One System Prompt Fix

A Claude-powered travel-booking assistant is being tuned by eval hill-climbing: run a fixed eval, read the failures, change the app, and run again. In this illustrative round, six training transcripts show the assistant confirming a booking before the traveller has given dates. One other transcript shows it confusing two airports. Three candidate edits follow.

**Version A: rebuild the prompt around airport codes.** This edit reacts to a single striking failure. Spotting a pattern in one case and rewriting everything around it is called overgeneralizing, and no other mistake lowers the score as often. The size of a change should match how many cases display the behavior, which here points to the missing dates.

**Version B: paste the six failed conversations into the prompt and add "Always be careful and thoughtful."** Version B has two faults. The prompt should state the behavior that went wrong, not carry the content of the failing cases. The added sentence is also advice that no result could ever prove wrong. The de-fluff pass, run every round, exists to delete lines of this kind. Without it they settle into the prompt, consume tokens and weaken the instructions that do matter.

**Version C: add "Ask for travel dates before confirming any booking" to the system prompt, and state the same requirement in the booking tool's description.** The analyzer, the role that reads failures and proposes changes, cites the six traces as its evidence. Although two places are edited, the round still holds one idea, because both edits test the same hypothesis about why the cases fail. The one-idea rule counts explanations, not files.

Version C goes into the round.